Running Claude Opus 5.5 on Amazon Bedrock puts you on a different support list than running Claude Opus 5.6 there. Opus 5.5 appears with Opus 5, Sonnet 5.5, Fable 5.1, Fable 5 and Mythos 5.1 under Amazon Bedrock. Opus 5.6 appears only with Fable 5.2 and Sonnet 5.6, under Amazon Bedrock (bedrock-runtime). Both lists describe the Messages API beta that makes retrying a refusal on another model cheaper, known as fallback credit.